A support operations engineer at a property management company keeps getting reports that screen sharing "just failed", with nothing in the logs to say why. He wants the page to capture what went wrong. The Cobrowse SDK API reference in the partner-built Zoom plugin for Claude documents an `error` event for this:

```javascript
cobrowse.on('error', (error) => {
  // error.code - Error code
  // error.message - Error description
});
```

The Zoom Cobrowse SDK passes the callback an error object with two fields. `error.code` is the error code and `error.message` is the error description. He attaches the listener to the `cobrowse` object created by `new ZoomCobrowse(config)` and logs both fields, so each report comes with a code to group by and a description to read.